The folder of papers on a public health postdoc's laptop has grown past three hundred files. His methods chapter is still rough, and a survey dataset is waiting to be understood.

Each of these jobs appears in what Anthropic says Claude can do for university researchers. On its higher education page, Anthropic states that Claude can work through literature spanning hundreds of papers, which is the scale of the postdoc's reading pile. It also says Claude can refine a methodology section and interpret a dataset.

Anthropic gives a sample prompt in this vein: "Review this grant proposal draft and suggest stronger evidence for the methodology section." The postdoc could word a similar request about his own chapter.